**Anatomy of the cluster-wide patch loop**

The loop that stores objects as Agent Sandbox `v1beta1` in the self-hosted Claude Managed Agents move on GKE iterates over four types. `kubectl get -A` prints a namespace and name per object, and `while read` sends each one an empty merge patch. Its reach is the entire cluster, so other applications that use Agent Sandbox must have their objects migrated beforehand.

```bash
for type in sandboxes.agents.x-k8s.io sandboxclaims.extensions.agents.x-k8s.io \
  sandboxtemplates.extensions.agents.x-k8s.io \
  sandboxwarmpools.extensions.agents.x-k8s.io; do
  kubectl get "$type" -A \
    -o jsonpath='{range .items[*]}{.metadata.namespace} {.metadata.name}{"\n"}{end}' |
    while read -r namespace name; do
      kubectl -n "$namespace" patch "$type" "$name" --type=merge -p '{}'
    done
done
```